A department head learns her vendor contract is going back for negotiation and wonders whether anything is now waiting on her. The NEEDS CHANGES template in the stakeholder-summary skill, part of the commercial-legal plugin in Anthropic's claude-for-legal repository, is used when the contract review found problems, and its checklist takes one of two forms:

```markdown
**What you need to do:**
- [ ] Nothing yet — I'll let you know when it's back from them.
  OR
- [ ] [Business decision they need to make: "If they won't budge on X, are you
  okay with Y, or do we walk?"]
```

In the first form she simply waits until the contract comes back from the counterparty. In the second she has a business decision to make, such as accepting an alternative or walking away if the counterparty refuses to move on a point.